**The MCP project in "Claude with Amazon Bedrock"**

The Claude Academy course "Claude with Amazon Bedrock" includes a hands-on Model Context Protocol (MCP) project: a CLI-based chatbot. Through its command-line interface, users chat with a set of documents. The project exists to help learners understand how MCP clients and MCP servers work together, and it gives practical experience with both sides of the MCP architecture.